**Q: Manual refusal retry on Claude Platform. Steps?**

There are three, as laid out in the example "Retrying a refused request on another model." First, your own code detects the refusal. Second, it sends the request to a second model. Third, it keeps the conversation on that second model. That last part belongs to the pattern as much as the first two do: in a chat app, say, the user's follow-up messages continue on the second model after the retry. All of this logic lives in your application code, and the example pairs a sample with its result so you can see the flow.